**Question:** No SSH option in the Code environment picker. Claude Desktop on 3P. Bug?

**Answer:** That is the default behavior. In Claude Desktop on third-party (3P), SSH remote sessions, which run the Claude Code engine on a machine reached over SSH, are off until hosts are allowed with the `sshHostAllowlist` setting. While they are off, the environment picker offers no SSH host, and any attempt to connect to a saved host is refused. The reason for the default is that enabling the feature sends your inference credential to the hosts that users connect to, unless the credential is one that stays on the device. Check your version as well: SSH remote sessions on 3P require Claude Desktop 1.40609.0 or later.